When each person needs to reach the Zoom MCP server under their own Zoom account, the documented approach is user-level OAuth on a General app. Every user signs in and authorizes individually, which yields a bearer token, and the bundled connector declared in `.mcp.json` passes that token along. This approach is laid out in the OAuth setup guide of the zoom-mcp skill, part of the partner-built Zoom plugin in Anthropic's knowledge-work-plugins repository.